**Finding the OAuth scope for a Zoom endpoint**

A developer who needs to know which granular OAuth scope a Zoom API endpoint requires can look it up in an endpoint-to-scope mapping. For account-level calls, such as reading dashboards, handling data requests or managing Information Barrier policies, the entries sit in the Zoom Account part of that mapping, which covers further endpoint groups as well. The mapping ships with the partner-built Zoom plugin in Anthropic's knowledge-work-plugins repository on GitHub, inside the plugin's oauth skill, at the path `skills/oauth/references/granular-scopes.md`.